**Q: I've negotiated commercial contracts for fifteen years and our firm has set positions on most clauses. When Claude for Word drafts or revises language, can I assume the result lines up with them?**

No, check it yourself. Anyone using Claude for Word, Anthropic's add-in for Microsoft Word, should verify that its outputs match their firm's playbook and standard positions. If you ask it to insert fallback language or to flag provisions that look off-market, compare what comes back with what your firm normally accepts before you rely on it.

Anthropic does not recommend the add-in as a replacement for legal or financial judgment, or for litigation filings and audit-critical documents without verification. When edits arrive as tracked changes, review each one before accepting it.